**When none of the usual causes explains it**

You've looked at which models ran, checked the refusal categories, and confirmed the permitted fallback models, yet the behavior of server-side fallback is still unexplained. At that point, support can help with this Claude API beta, in which a refused request is retried on a different model. The message to support should contain two things from the affected call: its request ID and the `stop_details` from its response.